Four or five planning turns versus one shot was the contrast Zendesk's Abhinay Kathuria drew when explaining the company's model choice for custom agents. A competitor model might need that many turns to arrive at the same conclusion, he said, while Sonnet could handle a lot of those cases in a single attempt. Fewer steps to a decision in Zendesk's own testing, along with doing "exceedingly well" on pilot tasks such as reading PDFs, lay behind the selection of Claude Sonnet 4.6.